**Where do Slack defaults sit in Claude Tag's lookup order, above or below the workspace?**

They come third. In an Anthropic-hosted environment, Agent Proxy checks Bundles in this order:

1. The Slack channel's, including those that a claude.ai rule applies in many channels.
2. The channel's workspace's.
3. Your Slack defaults', which cover every workspace.
4. Wider ones, such as your organization's.

It stops at the first level where a domain entry (an allow or block rule) or a Bundle credential matches. Three exceptions exist: read-only entries can carry a priority that the API doesn't show, an allowed request usually still gets a matching credential from a wider level, and a channel with channel-only access can't use credentials from its workspace or wider. The Claude Tag API is in beta, for Claude Enterprise only.